**Decision guide: resources, prompts and completions in an MCP server's capabilities**

Authors of Model Context Protocol (MCP) servers on version 2026-07-28 describe their features in the `ServerCapabilities` object. The questions below settle three of its optional fields.

**Does the server offer any resources to read?** If so, include `resources`. It takes two optional booleans: `subscribe` covers subscribing to updates of individual resources, and `listChanged` covers notifications that the resource list has changed. Neither flag requires the other, which leaves four declarations to choose from:

| The server supports | Declaration |
|---|---|
| Reading, at minimum baseline | `{ "resources": {} }` |
| Individual resource updates only | `{ "resources": { "subscribe": true } }` |
| List change notifications only | `{ "resources": { "listChanged": true } }` |
| All resource notifications | `{ "resources": { "subscribe": true, "listChanged": true } }` |

**Does the server offer any prompt templates?** Include `prompts` when it does. Choose `{ "prompts": {} }` for baseline support. Choose `{ "prompts": { "listChanged": true } }` when the server also supports notifying about changes to the prompt list. Unlike `resources`, this field defines only the one flag.

**Can the server suggest values to autocomplete arguments?** Argument autocompletion suggestions are announced with `completions`, and `{ "completions": {} }` is the minimum baseline declaration.

As an illustration, a server that exposes readable files, reports when files join or leave its list, and has neither prompt templates nor autocompletion would pick the third row of the table and omit both `prompts` and `completions`.